To brief a startup CEO, an agent needs to know what is scheduled, what has been written, and how the executive likes things done. Upcoming meetings and their detailed notes come from a mock calendar covering the next few days. Account notes for a coming customer call, board pre-read questions and a Q1 priorities draft come from mock documents. Email templates, board protocol and exec communication preferences come from a mock knowledge base. These three kinds of data make up the scenario material for the Chief of Staff Agent breakout in anthropics/agent-sdk-workshop.